A crossword publisher generates draft clues with Claude on Amazon Bedrock. When an editor rejects a clue, she asks what wording produced it, and the developer has been pasting requests and replies into a shared spreadsheet by hand so that he can answer her.

Amazon Bedrock's invocation logging service replaces the spreadsheet. It is a Bedrock service that lets you log the prompts and completions associated with your usage, meaning the text sent to Claude and the text Claude returned. Once the developer turns it on, a rejected clue can be checked against the request behind it.

Enabling invocation logging does not give AWS any access to your content, and it does not give Anthropic any access either. Anthropic recommends logging activity on at least a 30-day rolling basis.